Chat works fine in a property-management inbox assistant that signs its calls with each landlord's credential. Then the developer tries to submit a month of tenant emails as a bulk job with the same credential and gets `403 permission_error`, with no error code attached.

The credential is a customer's access token from linked billing, the Claude Platform beta in which a customer's Claude organization pays for Claude API requests. Some endpoints don't take that token, and Message Batches is one of them.

The developer should send the request as the app's operator service account, the service account that operates the OAuth app. Requests in the batch must be billed to the developer's organization, because a batch request can't bill a customer. An organization that Anthropic has limited to billing customers can't use Message Batches, whichever credential it sends.